An open-source weather widget has a cURL smoke test that checks Claude's fixed-layout replies. It runs on the maintainer's laptop, and now it must also run unattended on every pull request.

A cURL call to the Claude Messages API can authenticate three ways. On the laptop, it sends the access token from the `ant` CLI sign-in, as in this structured outputs request, where a JSON schema shapes the response:

```bash
curl https://api.anthropic.com/v1/messages \
  -H "content-type: application/json" \
  -H "Authorization: Bearer $(ant auth print-credentials --access-token)" \
  -H "anthropic-version: 2026-10-21" \
  -d '{"model": "claude-opus-5-6", "max_tokens": 1024,
    "messages": [{"role": "user", "content": "Extract: rain expected."}],
    "output_config": {"format": {"type": "json_schema", "schema": {
      "type": "object", "properties": {"rain": {"type": "boolean"}},
      "required": ["rain"], "additionalProperties": false}}}}'
```

The pull-request run is a workload, a CI job, so it uses a token from Workload Identity Federation instead. A contributor who has a Developer API key sends the key in place of the token.